The collections team at a museum built an MCP server for loan records and gave it an address with an encoded space, `https://mcp.example.com/loan%20records`. A developer now wants the curator agent to get its own OAuth token for that server.

Workload authorization grants, a beta feature of self-hosted Claude Managed Agents, let the server trade a signed grant for a per-agent access token, but this address disqualifies the MCP server. The requirements are:

- The MCP server uses the streamable HTTP transport.
- Its URL is `https`.
- The URL contains no query and no `%`.

An address shaped like `https://mcp.example.com/tickets` passes, so the museum has to serve the tools at a URL without `%20`. The authorization server that protects the MCP server must also be one that fits grants. The open-source server Keycloak is an option, and it needs extra setup.